**Q: Added `forceLoginOrgUUID` to managed settings. Claude Code now refuses Foundry requests before anyone has even signed in. We only have `ANTHROPIC_FOUNDRY_API_KEY` there.**

The key needs `ANTHROPIC_FOUNDRY_RESOURCE` beside it. If the managed settings set a Microsoft Foundry key (`ANTHROPIC_FOUNDRY_API_KEY` or `ANTHROPIC_FOUNDRY_AUTH_TOKEN`) with neither that variable nor `ANTHROPIC_FOUNDRY_BASE_URL`, Claude Code refuses each request to a Foundry resource once the computer has `forceLoginOrgUUID` or `allowedAdminConsoleOrgUUIDs`. That applies outside Claude Desktop's sessions, even before a sign-in.

Add `ANTHROPIC_FOUNDRY_RESOURCE` to the managed settings. If Microsoft Foundry is your provider in the Enterprise Admin Console, give it the resource from the **Connection** page, because any other resource leads Claude Code to refuse each Foundry request after a sign-in.